**Managing incidents, services and on-call schedules from Claude**

Someone who wants to handle incidents, services and on-call schedules through Claude can find a listing for that job in the Claude marketplace. The entry is presented as official and as hosted by PagerDuty, and it is an MCP (Model Context Protocol) offering. An "Add to Claude" link on the page is the way to add it. The listing is the PagerDuty connector, which appears in the marketplace under the name PagerDuty.